Counting the Claude calls in her local-news publishing tool, an engineer reaches nine. One tags incoming tips by topic, another condenses council minutes, and a third runs as an agent that loops through tool calls to assemble an events listing. Her shortcut was a shared grading prompt for all of them, and its scores tell her little.

The count is normal: one Claude app can easily hold ten things worth evaluating, with a classifier here, a summarizer there and an agent loop elsewhere. They do not share inputs or a definition of success. The tagger takes tips, the summarizer takes minutes, and the agent's output may be a tool trajectory. Each therefore gets its own eval with its own input set and its own grading method, one flow per eval, beginning with the flow that needs a number first.